**Claude Code across the software development lifecycle**

Claude Code, Anthropic's coding agent, is designed to help at every stage of the software development lifecycle. Its range starts with exploring a codebase the developer doesn't know yet and extends to shipping production code and maintaining it. The lifecycle has five stages, in this order:

1. Discover
2. Design
3. Build
4. Deploy
5. Support and scale

Writing code belongs to Build, which is only one of the five.